**Q: My Claude Code PostModelSwitch hook crashed on a `source` of "auto" with a null `requested_model`. I thought source was always command, picker or sdk?**

Those three are the values a `PreModelSwitch` hook sees. `PostModelSwitch` hooks (Claude Code v2.1.251 or later) run after the session's model changes, and they can receive two more:

- `"auto"` means Claude Code made the change itself, for example an automatic model fallback. In this case `requested_model` is `null`.
- `"resume"` means Claude Code restored a model because you resumed a session. Here `requested_model` holds the saved model setting that was restored.

Handle all five values: `"command"`, `"picker"`, `"sdk"`, `"auto"` and `"resume"`. Your code should also accept `null` for `requested_model`, which additionally appears when a request was for the default model.